`check_case_status` and `find_cases_that_cite` are two of the tools in the Descrybe Connector, part of the Descrybe Legal Engine plugin in the Claude marketplace. The plugin's listing says the connector can check case treatment status and find citing cases. Both abilities belong to the legal research toolset that the connector makes available to Claude for working with U.S. primary law.